**Decision Guide: Which Typefully Requests Suit Your Role?**

Typefully is described in its Claude marketplace listing as the social media scheduler that top creators and brands use to write, schedule, and publish tweets, threads, and posts. It covers X (Twitter), LinkedIn, Substack, Threads, Bluesky, and Mastodon. The same listing calls it purpose-built for three groups. The pairings below suggest a starting request for each group, though every request is open to any user with Typefully connected to Claude.

**If you are a founder building an audience,** start with timing. You can ask Claude to schedule a post at your best times, or to publish right away when the post should not wait. Publishing immediately requires your explicit confirmation, according to the listing.

**If you are a creator trying to post consistently,** think in weeks instead of single posts. Claude can be asked to plan the week ahead on your content calendar, the schedule of what you intend to publish and when.

**If you are a marketer running brand accounts,** and colleagues review your drafts, use the team collaboration features. You can have Claude add a comment to a draft, reply to a teammate's comment, or resolve a comment once it has been dealt with.

**If more than one description fits,** combine the requests. A founder who works with a marketer might plan the week on the calendar first, settle the comments on each draft, and then schedule the finished posts.